**My sign-out call to the Claude Enterprise Admin API died halfway, and the audit log shows nothing. I thought every attempt got logged there?**

Only completed sign-outs reach the audit log. When the beta request that signs a member out everywhere stops partway, the audit log gets no entry for it.

The partial attempt is visible elsewhere if your Claude Enterprise organization has the Compliance API. Its Activity Feed lists the interrupted request with `completed` set to `false`. Finished sign-outs show up in the Activity Feed as well, as `org_user_trusted_devices_revoked`, along with counts of how many trusted devices and how many sessions the request ended. A trusted device is a browser, computer or phone that the person registered as trusted for sensitive actions.